`order_by="updated_at"` with `order="asc"` makes the Anthropic Python SDK list Claude Academy enrollments (members' records in courses) beginning with the one that changed longest ago. In that order, your next run can start at the last enrollment you read. The call goes to the Admin API on an `anthropic.Anthropic()` client, needs an Enterprise Admin API key with the `read:academy` scope, and is for Claude Enterprise organizations without HIPAA readiness enabled.

```python
client = anthropic.Anthropic()

enrollments = client.organization.academy.enrollments.list(
    order_by="updated_at", order="asc", limit=1000
)
```